An IT administrator at an architecture studio wants a dashboard that shows every open chat room in the company account, what has happened in each one, and its retention setting, with a button to change that setting. Each piece maps to an account-level Zoom Team Chat endpoint, and the Zoom plugin in Anthropic's knowledge-work-plugins repository lists their granular OAuth scopes, the per-endpoint permissions, in `granular-scopes.md`.

- List the account's public channels: `team_chat:read:list_channels:admin`
- List channel activity logs: `team_chat:read:list_channel_activity_logs:admin`
- Get a channel's retention policy: `team_chat:read:retention:admin`
- Update a channel's retention policy: `team_chat:update:retention:admin`

Each of these endpoints lists only the admin scope, with no plain counterpart. Reading and changing retention are separate permissions, so a view-only dashboard needs the three `read` scopes, and the change button adds `team_chat:update:retention:admin`.